At a consultancy, Mei works across Python services, TypeScript front ends, API design and databases, often in the same week. She would like her Claude Code plugin to have a specialist for each area, with the right one chosen for a task without her naming it.

Anthropic's plugin-dev plugin describes a fitting layout in its plugin-structure skill. The component-patterns reference calls it capability-based organization, in which agents are arranged by specific capabilities:

```
agents/
├── python-expert.md        # Python-specific
├── typescript-expert.md    # TypeScript-specific
├── api-specialist.md       # API design
└── database-specialist.md  # Database work
```

According to the reference, the pattern suits technology-specific agents, a focus on domain expertise, and automatic agent selection. The same reference says that when a task arrives, Claude Code evaluates capabilities and selects an agent. Mei can create one agent file for each technology or domain that her projects cover.